A vault, in Claude Managed Agents, holds credentials for MCP server URLs, and a session picks it up through the `vault_ids:` array. The array accepts one or more vault IDs and is passed to the Ruby SDK's `client.beta.sessions.create`. The attached vaults should contain credentials for the MCP server URLs that the agent declares, since the agent's own declaration carries no auth.

```ruby
session = client.beta.sessions.create(
  agent: {type: "agent", id: agent.id, version: agent.version},
  environment_id: environment.id,
  async_tools: {type: "enabled"},
  vault_ids: [vault.id]
)
```